**Q: GitHub repo, Claude Code `/ship` watch, "terminal prompts disabled". Quickest fix?**

Git needed a sign-in and couldn't ask you. Open a second terminal in your checkout and run:

```shell
gh auth setup-git
```

The command sets up git to use your GitHub CLI (`gh`) sign-in, and it applies to all your repositories on GitHub. Running it ends the watch, which is Claude's ongoing work on the pull request under `/ship` or `/steward`. To start the watch again, type `/steward` at the Claude Code prompt. If you named a `+botname` or a base branch the first time, repeat it when you restart.